On a Windows workstation, a game developer has Claude Code start a long-running asset watcher in PowerShell. After she sends the session to the background, the watcher is still running, and she has been ending it by hand.

This is Claude Code's default on Windows. Commands from the PowerShell tool start through a `cmd.exe` launcher, which lets a PowerShell command running in the background carry over to the session's next process, for example when the session is backgrounded.

She would rather the command end along with the process, so she sets `CLAUDE_CODE_DISABLE_WINDOWS_SHELL_LAUNCHER` to `1`, available in Claude Code v2.1.269 or later:

```powershell
$env:CLAUDE_CODE_DISABLE_WINDOWS_SHELL_LAUNCHER = "1"
claude
```

PowerShell commands now start directly, with no launcher, and a backgrounded one stops when the session's process exits. Bash commands behave the same with or without the variable.